The `target` object tells a member of Claude's browser use tool (`browser_toolset_20260801`) where on the page to act. It has two shapes, distinguished by `type`. A `CoordinateTarget` has `type` `"coordinate"` plus integer `x` and `y` values in viewport pixels. A `RefTarget` has `type` `"ref"` and a `ref` string naming an element that `read_page` or `find` returned earlier. One example of each shape follows:

```json
{ "type": "coordinate", "x": 320, "y": 180 }
```

```json
{ "type": "ref", "ref": "ref_2" }
```